Naming rules for a Linked billing (beta) OAuth app exist alongside a practical point: customers read the **Name** at approval time, so it should lead with the product's own name. "Example Analytics for Claude" shows the pattern. The Claude Console name can't open with "Claude", with "Anthropic", or with a look-alike of either, and the word "official" can't sit next to "Claude" or "Anthropic".